On a Claude API tool definition, `cache_control` marks that definition as a prompt-cache breakpoint. All tools support it, although it can't be combined with `defer_loading: true` on the same tool. The client toolsets `computer_toolset_20260801` and `browser_toolset_20260801` each declare a fixed set of member tools through one entry, and for them the property belongs at the top level of that entry, never within a member's settings in `configs`:

```json
{
  "type": "computer_toolset_20260801",
  "cache_control": { "type": "ephemeral" }
}
```